**Keeping the input stream open on older Python Agent SDK releases**

An approval callback in the Python Claude Agent SDK needs the input stream to stay open. In releases earlier than 0.2.140, passing the callback as `can_use_tool` is not enough by itself, and the application has to take one more step. That step is registering a `PreToolUse` hook that returns `{"continue_": True}`.

```python
options = ClaudeAgentOptions(
    # Before SDK 0.2.140, also register a PreToolUse hook that returns
    # {"continue_": True} to keep the input stream open for can_use_tool
    can_use_tool=can_use_tool,
)
```